A community theatre wants an agent to read cue lists from the lighting booth's computer. The volunteer developer has started pricing a domain name and a webhook server, assuming the agent needs an address to call.

None of that is required for a host-side custom tool in Claude Managed Agents, because the pattern exposes no public endpoint. The orchestrator, the program on the booth computer that drives the session, is a client and not a server. It already holds the session's SSE stream open using the theatre's Anthropic API key, and the agent's request arrives on that stream as an `agent.custom_tool_use` event.

For an allowed call, the orchestrator reads the cue list locally and returns a `user.custom_tool_result` event through `events.send()`, under the same key. Both directions run over calls the orchestrator makes itself, so nothing unauthenticated is listening in the booth.